**Locating code that rewrites Claude API conversation history**

Suppose an agent built on Claude Fable 5.1 keeps losing its earlier reasoning. That model has preserved thinking, meaning the Claude API requires the system prompt, tools and messages before a replayed `thinking` block to match what was originally sent. The developer needs a reading list of places where the code might alter that history. One command produces it, as `file:line` locations sorted into groups by cause:

```text
python3 shared/preserved-thinking-migration/prefix_diff.py --scan path/to/repo
```

This is the `--scan` mode of `prefix_diff.py`, and its argument is the path of the application's repository.